**After I rename an External Storage, what comes back? I'm writing the code that parses the response.**

The Claude API's beta Update External Storage endpoint returns a `BetaExternalStorage` object, which describes the bucket in your organization's own cloud account. Anthropic's sample 200 response looks like this:

```json
{
  "id": "estrg_01SDCCSbTxrXDpWc1phhtcfK",
  "created_at": "2024-10-30T23:58:27.427722Z",
  "display_name": "display_name",
  "provider_config": {
    "account_id": "111122223333",
    "bucket_name": "acme-safety-retention",
    "region": "us-east-1",
    "type": "aws"
  },
  "setup_template_version": "2",
  "status": {
    "type": "pending_configuration"
  },
  "type": "external_storage",
  "updated_at": "2024-10-30T23:58:27.427722Z",
  "user_profile_id": "uprof_01SDCCSbTxrXDpWc1phhtcfK"
}
```

When parsing, note that `status` is an object with its own `type` key, while the top-level `type` is `"external_storage"`. In this sample, `setup_template_version` is a string.